The GitHub page in Claude Tag admin settings assigns repositories to places. Go to **Organization settings > Claude Tag**, select the **Claude's connectors** tab under **Claude's access**, and open **GitHub**. Under **Assign access**, find the row for **Slack** (every workspace and channel) or for one workspace or channel; if it's missing, click **Add place**, choose it under **Where**, and click **Add**. In the **Access** column, click **Select access** and choose repositories, or a bundle under **Bundles**. Click **Save changes**. Granting requires the Owner role or Claude Tag Admin permission.